**`ar-us`, `ar-eu`, `ar-global` in the EFS key service address**

`ar-us`, `ar-eu`, and `ar-global` are the parts of the key service's address that change by region in Enterprise Frontier Safeguards (EFS, beta) on Google Cloud. The `us` form is `cmek-service@pinnacle-antfort-ar-us.iam.gserviceaccount.com`. Each region a key serves needs two bindings for its account, `roles/cloudkms.cryptoKeyEncrypterDecrypter` and `roles/cloudkms.viewer`. The first binding for `global` looks like this, and the second repeats it with the viewer role:

```bash
gcloud kms keys add-iam-policy-binding KEY \
  --project=KEY_PROJECT_ID --keyring=KEY_RING --location=LOCATION \
  --member=serviceAccount:cmek-service@pinnacle-antfort-ar-global.iam.gserviceaccount.com \
  --role=roles/cloudkms.cryptoKeyEncrypterDecrypter
```